A print shop's ordering agent streams replies from Claude Sonnet 5.6 and submits jobs through a strict `queue_print_job` tool. When a stream ended abruptly, the developer's code patched up the partial arguments and ran the call anyway, and a poster job went out with no paper size.

A streamed tool call is finished only once its `content_block_stop` event arrives. On Claude Sonnet 5.6, in streams that use structured outputs or strict tool use, a call lacking that event is unfinished and must be discarded. Don't execute it, and don't send it back to the API in the conversation history.

The agent should therefore track, for each tool call, whether `content_block_stop` was received. It should also be ready for such a stream to end with an `error` event. Completed calls run only when the stop reason is `tool_use`.